Before meeting a client who keeps asking about interest rates and international stocks, an advisor has both topics searched on the firm's research service. He wants to know where the findings will land in his prep notes and where the citations go.

In Anthropic's Claude for Financial Advisors plugin, the pre-meeting template for client review prep calls the research platform source 9. Its findings appear in a block headed "Research platform — [provider] — For discussion" within the Talking Points & Anticipated Questions section, below only the underperformance point. The block holds one entry per topic searched, exactly as returned and in the order searched, so rates come first if he searched them first.

The read's Sources lines do not go in that block. They go under the "Sources and as-of" line of the Data Note, the part near the top that lists each system read.